**Troubleshooting Claude's file transfers: update and start fresh**

File transfers with connectors (beta) let Claude send files to connected apps and save files from them, but not every chat supports them. Some chats, including many older ones, can't send or save files. If Claude can't do either, update Claude Code or the Claude app to the latest version, then start a new session or chat.